A treasury analyst types into Claude Code, "This wallet has too many transactions," without knowing that any feature exists for the problem. She wonders whether she needs special wording to get useful help.

She doesn't. The `tres-rollup-rules` skill in the TRES Finance plugin is meant to trigger on requests about aggregating or consolidating transactions, reducing transaction noise, or rolling up gas fees, staking rewards or micro-transactions. Its listed phrases include "suggest rollup rules", "too many transactions" and "daily rollup". A rollup rule merges repetitive sub-transactions into one aggregated entry per day or month.

The skill also tells Claude to raise the idea unprompted: when a wallet has too many transactions, high-frequency activity or noisy ledger entries, Claude should proactively suggest rollup rules.